**Q: My understanding is that Claude's MongoDB Atlas plugin has tools for database users and access lists, plus some for orgs and projects. Have I got that right?**

Yes, the plugin's Claude marketplace listing shows both groups. For access lists and database users, it names `atlas-create-access-list`, `atlas-inspect-access-list`, `atlas-create-db-user` and `atlas-list-db-users`. For organizations and projects, it names `atlas-list-orgs`, `atlas-list-projects` and `atlas-create-project`. The first group lines up with the listing's statement that the MongoDB Atlas plugin can manage database users and IP access lists as part of managing Atlas infrastructure.